**We have Zero Data Retention for Claude Code on our Enterprise plan, so I assume the same protection extends to artifacts if we enable them. Correct?**

That assumption is mistaken. Zero Data Retention (ZDR) for Claude Code does not cover artifacts. Anthropic's Claude changelog, which announced that Claude Enterprise organizations with ZDR for Claude Code can now use artifacts in chat and in Claude Cowork on desktop, states it directly: "ZDR doesn't cover artifacts, so check that they fit your data policies first." Do that review before enabling the feature. Artifacts remain off until an Owner turns them on in Organization settings > Artifacts, so the check can be completed before anyone in the organization starts using them.